Setting a custom role's **Security posture** row to **Can manage** gives its members the ability to see claude.ai's Security posture page, attest there, and clear attestations, with no Owner role involved. Turning the page off and on is not included. The setting takes effect only for someone listed as **Custom** under role type on the Members page. A member whose role type is something else, such as **User** or **Admin**, gains no access to the page from any custom role.